**Our support bot runs on Claude Managed Agents, and long answers take ages to show up. Is the event stream buffering them on purpose?**

Yes, buffering is the default. In Claude Managed Agents (beta), response text arrives on the session event stream as `agent.message` events, and each one goes out only once the model request behind it has completed. Until then, your client has none of that request's text to display.

The feature for this situation is event deltas. Once you opt in on a stream connection with the `event_deltas[]` query parameter, you can render the text piece by piece as a live preview while the model is still generating it. The buffered `agent.message` still follows and remains the authoritative version.